`computer-use-demo`, in the `anthropics/claude-quickstarts` GitHub repository, is the reference implementation for Claude's computer use tool and includes all the components needed to have Claude use a computer. You can also build a custom environment. That requires a virtualized or containerized environment, an implementation of the computer use tool's actions, an agent loop that interacts with the Claude API and runs the `tool_use` results, and an API or UI through which user input starts the loop.